A telecom's training team labels staff as "talkers" or "builders" by comparing two message totals, and in late November many labels flip. The developer reads both totals from `chat_cowork_unified_metrics` in List User Activity, an endpoint of the Claude Enterprise Analytics API.

The session rule of November 20, 2026 moved the dividing line. In Chat and Cowork unified, a session now began with Claude's first successful Bash command, file creation, or file edit on a UTC day. Messages counted in `chat` before that point and in `sessions` after it, so `message_count` could rise or fall in each object. Tool actions and file edits counted in `sessions` during the session, and `action_count` and `file_edit_count` could move either way. `sessions.distinct_session_count` could be higher, or lower for some users.

The rollout was gradual, so the label thresholds need rechecking.